Priya maintains a large Rails app and wants a dependency cleanup to run out of sight while she works, with the option to step in later. From scripting habit she types both flags:

```bash
claude --bg -p "clean up unused dependencies"
```

Claude Code does not allow `--bg` together with `-p` or `--print` in one `claude` invocation, because the flags ask for incompatible things. `--bg` starts a background session, which she would later attach to with `claude agents`. `--print` runs non-interactively and never starts the interactive session that `claude agents` attaches to. A job launched with both would be unattachable, and Claude Code v2.1.198 or later says so in a conflict message.

Since Priya wants to step in later, `--bg` alone fits her goal: `claude --bg "clean up unused dependencies"`.